**Three graders, one `expected` field in my Claude app's eval cases. What goes in it for each?**

It differs by grading method:

- **Programmatic check** (code tests the output, for example by exact match or against a label from a fixed set): `expected` is the literal target, such as the correct label.
- **Pairwise comparison** (a judge model reads two candidate outputs and picks the better one): `expected` is the baseline response that the new output is compared against.
- **Pointwise rubric** (a judge model scores a single output against written criteria): `expected` might be the rubric text for that specific case, which the judge reads while grading.

Only the first of these is an "answer" in the usual sense. In the other two, the field supplies the judge with a reference response or with criteria.